Multiple days of manual work used to go into the blog posts and landing pages that appear on dealer websites. Claude now helps produce them, optimized for search engines (SEO), in a form that preserves the unique voice of each dealership and can be adapted to specific audiences. Anthropic's case study attributes this work to Dealer.com managed services, one of Cox Automotive's products.